Customers affected by a bug or limitation need to know where it stands and how to get around it. An article for that purpose states one of four statuses at the top, along with who or what is affected and when the page was last updated:

```
**Status:** [Investigating / Workaround Available / Fix In Progress / Resolved]
**Affected:** [Who/what is affected]
**Last updated:** [Date]
```

Below come Symptoms, Workaround (steps, or "No workaround available"), Fix Timeline and a list of dated Updates. This is the known issue template that Claude uses in `/kb-article`, a skill in the customer-support plugin of Anthropic's knowledge-work-plugins repository.